**Decision guide: choosing a loop type in Claude Code**

The Claude Code team defines loops as agents that repeat cycles of work until a stop condition is met. It sorts them by trigger, stopping rule, Claude Code primitive and suitable task. These questions follow the team's June 30, 2026 guidance.

**Does the task need a complex loop at all?** Not every task does. The team says to start with the simplest solution and use loop patterns selectively. A shorter task outside any regular process or schedule suits a turn-based loop, which an ordinary prompt starts.

**Are the exit criteria verifiable?** If so, use a goal-based loop with `/goal`. A manual, real-time prompt starts it, and it ends when the goal is achieved or a maximum number of turns is hit. Control usage with specific completion criteria and an explicit cap, for example "stop after 5 tries."

**Does the work recur, or depend on an external system?** Choose a time-based loop with `/loop` or `/schedule`. It fires at a specified interval and runs until you cancel it or the work is done, as when a PR merges or a queue empties. Longer intervals, or reacting to events instead of time, keep usage in check.

**Is it a recurring stream of well-defined work?** Bug reports, issue triage, migrations and dependency upgrades fit a proactive loop, which an event or schedule triggers with no human in real time. Individual tasks exit on meeting their goals, and the routine continues until you turn it off. Send routines to smaller, faster models, and use the most capable model for judgment calls.